A mentor teacher observing a sixth-grade unit notices that the class diagram on the wall looks the same in the final week as it did in the first. The science reference of Anthropic's `k12-lesson-plan-creation` skill treats model revision in grades 6–8 as cumulative and lists this as a non-negotiable. The lesson structure includes a Model Revision phase of 5–10 minutes, in which students revise the explanatory model, individual and/or class consensus, to reflect new understanding. Two questions guide the work: what does the model now explain that it couldn't before, and what does it still not explain? By the end of the unit, the class consensus model should visibly show the progression of understanding across lessons, which an unchanged diagram does not do.